**`forceRemoteSettingsRefresh` in Claude Code**

`forceRemoteSettingsRefresh` is a policy setting that Claude Code, Anthropic's agentic coding tool for the terminal, gained in version 2.1.92. When it is set, the CLI blocks startup until remote managed settings have been freshly fetched. If that fetch fails, the CLI exits. The changelog labels this behavior fail-closed, meaning a failed fetch stops the program instead of letting it continue.